**Custom authorization service: required updates for 0.20.0**

A custom authorization service, meaning one that you run yourself for self-hosted Claude Managed Agents, needs work as part of the upgrade to 0.20.0. Update the service's rules and also your settings. Skipping the update leads to one of two results: the server doesn't start, or the existing rules allow more than you intend.